**How do I remove a Message Batch through the Claude API?**

*I ran a batch job that's done now and I want to get rid of it. What's the call?*

Send an HTTP DELETE request to `/v1/messages/batches/{message_batch_id}`. The single path parameter, `message_batch_id`, is a string containing the ID of the Message Batch you want removed. For a batch with the ID `msgbatch_013Zva2CMHLNnXjNJJKqJ2EF`, the request line is:

```
DELETE /v1/messages/batches/msgbatch_013Zva2CMHLNnXjNJJKqJ2EF
```

Since your job is done, you meet the endpoint's one precondition: the Claude API deletes a Message Batch only after it has finished processing. A batch that is still in progress has to be canceled before you can delete it.